**Q: My Claude Code self-hosted runner dies a few seconds after launch, every time. I've restarted it five times. Should I keep going?**

No. When a runner has exited right after starting several times in a row, stop and diagnose it before the next restart. A runner is the process that executes cloud sessions inside your network for a self-hosted environment (public beta, Team and Enterprise plans). Check four things:

1. The last `[runner:fatal]` or `error:` line in its output, which says why it stopped.
2. What the service's environment can reach, such as its `PATH` and home directory.
3. The environment secret, which may be revoked or mistyped.
4. The environment's **Activity** tab on the **Cloud environments** page.

For guided diagnosis, run the runner's doctor subcommand on the runner host.